**Pull deal and account state (Claude Tag use case)**

"Pull deal and account state" is the Claude Tag use case for sales and customer success. Claude Tag is Claude in Slack, reached with an `@Claude` mention. Claude answers account questions in the thread, prepares pre-call briefs and produces a weekly pipeline digest. The channel needs a connection to Salesforce, HubSpot or Gong, where a connection is a tool that an admin has linked for the channel.